FXMacroData is a plugin listed in the Claude marketplace, where it can be added to Claude. According to its own listing, the plugin offers official economic data, release calendars and actual release times. The listing also names source-linked charts, release replays and FX backtests as part of the offering, where FX stands for foreign exchange, the trading of one currency against another.